A model picker in a multi-model chat workspace lets users select any Claude model from a dropdown. The maintainer added handling for declined requests only to the Opus entries and wonders which of the others need it.

Claude Platform's refusals and fallback feature covers detecting a response that a safety classifier declined (`stop_reason` set to `refusal`) and retrying on another model. Twelve models are supported:

| Family | Model IDs |
| --- | --- |
| Fable | `claude-fable-5-2`, `claude-fable-5-1`, `claude-fable-5` |
| Mythos | `claude-mythos-5-2`, `claude-mythos-5-1`, `claude-mythos-5` |
| Opus | `claude-opus-5-6`, `claude-opus-5-5`, `claude-opus-5` |
| Sonnet | `claude-sonnet-5-6`, `claude-sonnet-5-5` |
| Haiku | `claude-haiku-5-5` |

Every dropdown entry that matches one of these IDs should get the same `stop_reason` check as the Opus entries. Picking the retry target is a separate matter: with server-side fallback, which is in beta, only permitted models can be named.